A brewery's handbook generator runs inside a plugin host that cannot handle streamed calls, and its output needs `max_tokens` of 25,000. The Anthropic TypeScript SDK rejects the call with an `AnthropicError`, because non-streaming Messages requests above 21,333 fail its long-request check, an estimate of whether the request could run over 10 minutes.

Setting a `timeout` turns that check off. The value doesn't matter, and neither does the place: the client and the individual request both count. The option takes milliseconds and limits each attempt.

```typescript
const client = new Anthropic();

const message = await client.messages.create(
  {
    max_tokens: 25000,
    messages: [{ role: "user", content: "Draft the cellar operations handbook." }],
    model: "claude-opus-5-6"
  },
  { timeout: 15 * 60 * 1000 }
);
```

This route is only for cases where neither streaming nor lowering `max_tokens` to 21,333 or less is possible. Some networks might still drop the idle connection.